**Decision guide: who gets the next email in an email-sequence flow?**

The `email-sequence` skill in Anthropic's Marketing plugin (knowledge-work-plugins repository) has Claude write rules that control how recipients move through a sequence. The questions below match each situation to the rule that handles it.

**Should this person be emailed at all right now?** Check the suppression rules. The skill says not to send if the recipient is already in another active sequence, has unsubscribed from marketing, or has contacted support in the last 48 hours.

**Has the person completed the desired action?** Apply the exit condition, which removes a recipient from the sequence on conversion. The skill requires "conversion" to be defined for each particular sequence.

**Can someone who left come back?** Re-entry rules answer this and set the conditions. One example lets a user who churns again 90 days later re-enter the win-back sequence.

**Is this specific email meant for them?** Read the email's segment/condition notes. They state who receives it and who skips it, using behavioral or attribute-based conditions such as "only send to users who have not completed setup".

**Did their engagement change the path?** Branching conditions define alternate routes. Someone who opened email 2 but did not click its CTA (call to action) can receive email 2b, a softer re-ask, instead of email 3. Someone who clicked the CTA in email 1 can skip email 2 and go directly to email 3.

**When does it go out?** Timing is given in days after the trigger event or after the previous email. The draft also notes whether engagement should shift it, for instance sending sooner to a recipient who opened without clicking.